`output_config.effort` is an optional setting in the Claude Messages API that controls how much effort the model puts into its response. Five values are valid: `low`, `medium`, `high`, `xhigh` and `max`. Higher levels may result in more thorough analysis, but they take longer. The field sits inside the `output_config` object of the request body, as this fragment shows:

```json
{"output_config": {"effort": "high"}}
```